`capabilities` is a read-only object on each item of the Anthropic Terraform provider's `anthropic_models` data source. It maps capability names to their support details. Keys are always present for all known capabilities, which are `async_tools`, `batch`, `citations`, `code_execution`, `context_management`, `effort`, `image_input`, `pdf_input`, `server_tools`, `structured_outputs` and `thinking`. Each of those eleven keys holds a nested object of its own.

```hcl
data "anthropic_models" "example" {}

output "capabilities" {
  value = { for m in data.anthropic_models.example.items : m.id => m.capabilities }
}
```